**`max_content_tokens` on the `web_fetch` override**

`max_content_tokens` is an optional int32 number, or null, on the Managed Agents `web_fetch` tool override in the `configs` array of `agent_toolset_20260401`. It sets the maximum number of tokens of fetched text content included in context per call. Binary content such as PDFs is not subject to it. The field is sent to the Claude API's Create Agent endpoint, `POST /v1/agents`, a beta requiring `managed-agents-2026-04-01` in the `anthropic-beta` header. The value below is only an example.

```json
{"name": "web_fetch", "max_content_tokens": 20000}
```